**Q: When picking AI champions in a retail organization, we should stick to the enthusiasts and leave the doubters out, right?**

A: No, Anthropic's Enterprise AI Transformation Guide for Retail includes the doubters. It advises identifying and empowering change champions at every organizational level, drawn from four types: respected managers who influence their peers, technical experts who understand both legacy systems and AI capabilities, early adopters enthusiastic about innovation, and skeptics whose questions reveal legitimate implementation concerns.

The guide also says what to give champions once they are chosen: additional training, direct access to leadership, and recognition that elevates their status while making their advocacy visible across the organization.